# Decision Guide: Failed Rejoin or Post-Release Change in a Zoom Contact Center Integration

The partner-built Zoom plugin for Claude, published in the anthropics/knowledge-work-plugins repository on GitHub, has a Contact Center skill with a guide named "Common Drift and Breaks". It gives likely causes and checks for five symptoms: missing engagement context, throwing Campaign SDK methods, an unresponsive native service, a failing rejoin flow, and behavior that changed after a release. The branches below cover the last two.

**Does the rejoin flow fail?**

The guide suspects three things: a mismatch in the deep link scheme or host, a rejoin URL or web relay page that was never configured, or app lifecycle hooks or context that were not initialized. Its checks are:

1. Verify the platform URL and deep link configuration.
2. Verify the admin rejoin settings.
3. Verify the wiring of the rejoin handler.

**Did behavior change after a release?**

The likely causes here concern versions. A minimum version enforcement date may have been reached, a deprecated callback may have been removed or changed, or the SDK may have new defaults in channel behavior. The checks for this branch are:

1. Confirm which SDK version is in production.
2. Review the changelog and deprecation notes.
3. Add adapter guards for optional fields and methods.

The two lists differ in where they direct attention. Rejoin checks examine link configuration, admin settings and handler code. Post-release checks start from the deployed SDK version and its change notes, and they end with a code change, the adapter guards, whereas all three rejoin steps are verifications.